**Q: I run an operations team, so I care about incident metrics more than migration speed. What numbers has Caylent shown for Claude in cloud operations?**

Two figures appear in Anthropic's case study on Caylent, both for Accelerate for Agentic Cloud Operations, Caylent's managed services offering. In that offering, Claude running on Amazon Bedrock AgentCore expedited 70% of remediation work and cut mean time to resolution, the average time taken to resolve an issue, by 40%. The 70% measures the share of remediation work that was expedited, while the 40% measures the drop in resolution time. The case study adds that Caylent's engineers meanwhile focus on the work that moves the business forward.